Rafael runs quality checks for a telecom's support assistant. Two specialist agents were just combined, and he worries about simple questions that only ever needed one of them, and about the agents working alongside.

Anthropic's single-agent-loop-kit addresses this in its merge step under "Read the neighbours' tasks." Because the merged agent holds both tool sets, tasks that used to need only one of the pair should be checked to confirm they did not get slower or start making calls they do not need. Agents that ran before or after the pair should still get what they were given before. To find where to look, Rafael reads "Paths that changed" in the comparison produced by `compare.py`, which lists the tasks whose route moved.